Months can pass before a team notices that its Claude API requests no longer hit the prompt cache. The original caching code was usually fine. What happened is a later edit to how the prompt gets assembled: the tool list lost its deterministic form, someone added history rewriting, or the system prompt gained a field whose value varies. From then on, each request misses. This is why Claude prompt caching failures are typically regressions and seldom flaws present from the start.